**Q: How do I see which workspaces a federation rule has, and attach another one? I looked for `Workspaces.New` in the Go client and came up empty.**

The method is named `Add`. In the Anthropic Go SDK, a federation rule's workspaces are managed with the beta service `client.Beta.Organization.Federation.Rules.Workspaces`.

`List` takes the federation rule ID and an `anthropic.BetaOrganizationFederationRuleWorkspaceListParams`. It sends GET /v1/organizations/federation_rules/{federation_rule_id}/workspaces and returns `*pagination.PageCursor[anthropic.BetaFederationRuleWorkspace]`. `Add` takes the federation rule ID and an `anthropic.BetaOrganizationFederationRuleWorkspaceAddParams`. It sends POST to the same path and returns `*anthropic.BetaFederationRuleWorkspace`.

```go
page, err := client.Beta.Organization.Federation.Rules.Workspaces.List(ctx, federationRuleID, listParams)

ws, err := client.Beta.Organization.Federation.Rules.Workspaces.Add(ctx, federationRuleID, addParams)
```